A Troubleshooting option for importing Claude Code CLI sessions was added to Code in Claude Desktop v1.20186.0 (2026-07-09). It takes sessions from the Claude Code command-line interface that are found on the same computer and brings them into the session list of the desktop app.